A shopping or merchant agent can have a flow that works and still have nothing measuring it. For that situation, the commerce-builder plugin for Claude Code (in the anthropics/commerce-agents repository on GitHub) offers a command that produces a test runner, ten initial cases drawn from the user's catalog, and a CI gate that replays recorded runs. That command is `/author-commerce-evals`. Responsibility is divided: the commerce-evals skill defines what a case looks like, which kinds of scorer exist and how runs are patterned, while the command decides the sequence in which the work gets done.